"Mine is empty too, but I have a button," says the co-founder of a genealogy search site. She and a teammate are comparing screens, and the organization's security review in claude.ai shows no results to either of them.

The Security posture page has been turned off. In that state, every member who can see the page gets no results and sees **Security Center is off** (the page itself is headed **Security Center**). The difference between the two screens comes from role. The **Turn on** button appears only for members who can turn the page off and on: an **Owner**, a **Primary owner**, or a member whose custom role has **Owner access**.

The co-founder is an Owner, so she can select **Turn on**. Her teammate, whose access comes only from **Can view** on a custom role, gets no button.